An enrollment, in Claude Academy, is one member's record in one course. Claude Academy is the site at academy.claude.com where Anthropic publishes its courses on using Claude. The Admin API lists the enrollments that belong to an organization, which lets that organization's own systems show who took which course and who completed it. The listing is offered only to Claude Enterprise organizations, and those with HIPAA readiness enabled cannot use it.